A tutoring company keeps a seating plan that pairs each student's name with a group name. Its developer wants students placed before the groups open, but the placement call expects something other than names.

In the Zoom Windows Meeting SDK, the Creator role preassigns users before breakout rooms start with `IBOCreator::AssignUserToBO(userId, roomId)`, which takes IDs. The Zoom plugin's example translates names through `IBOData`, the read-only Data role. It finds the user ID by looping over `GetUnassignedUserList()` and comparing `GetBOUserName(uid)`. It finds the room ID by looping over `GetBOMeetingIDList()` and comparing `GetBOMeetingByID(rid)->GetBOName()`.

```cpp
IList<const zchar_t*>* unassignedUsers = data->GetUnassignedUserList();
const zchar_t* userId = nullptr;
for (int i = 0; i < unassignedUsers->GetCount(); i++) {
    const zchar_t* uid = unassignedUsers->GetItem(i);
    if (wcscmp(data->GetBOUserName(uid), userName) == 0) {
        userId = uid;
        break;
    }
}
// roomId is found the same way
bool success = creator->AssignUserToBO(userId, roomId);
```

If either lookup fails, the example logs an error and returns.